Under a legal hold, a chat or a cloud session transcript may have to be preserved even though someone later deletes it. Fetching it after the fact fails, since the Compliance API cannot return deleted content. The copy has to exist beforehand. Whenever chat content or remote session transcripts must be retained past deletion, export the chat, file, artifact and remote session content to your own archive during ingestion.